**Won't a main agent that keeps going during delegation burn more tokens or produce sloppier code?**

*I have to justify the refactor to my manager, who expects a bigger bill. We use Claude Fable 5.1.*

On coding tasks with Claude Fable 5.1, quality, token usage, and cost all stay similar when the lead agent (the one that delegates) keeps working while its subagents run. What changes is speed: average time to completion drops. Present it to your manager as a time improvement at a comparable bill. Two limits apply. The result concerns coding tasks, and it is an average. Claude Fable 5.1 still often waits for its subagents, so the saved time comes from those runs in which the lead moves on to other work.